**Reading an agent's Slack trigger word**

*Some of our agent creation events have a blank `slack_alias` and others don't have the field at all. I've been treating both as "not on Slack". Is that okay?*

They mean different things. On a `ccr_agent_created` activity in the Claude API's compliance feed (`GET /v1/compliance/activities`), recorded when a Claude Code agent is created, `slack_alias` is the Slack trigger word that routes mentions to that agent. A non-empty value is the trigger word itself. An empty value means the agent responds to bare "@Claude" mentions, so it can be reached from Slack. The field is omitted when the agent is not addressable from Slack. A parser should therefore keep an empty string distinct from a missing field.